**Annotated listing: each argument of a compaction call, explained**

The Python listing below asks Claude to condense a short conversation through on-demand compaction, a beta feature of the Claude API in which the application requests a summary whenever it chooses.

```python
import anthropic
from anthropic.types.beta import BetaMessageParam

client = anthropic.Anthropic()

history: list[BetaMessageParam] = [
    {"role": "user", "content": "I am building a recipe app. Help me name the main entities in the data model."},
    {"role": "assistant", "content": "Start with Recipe, Ingredient, and Step. Add a RecipeIngredient entry that holds the quantity and unit for each ingredient in a recipe."},
    {"role": "user", "content": "Good. Now suggest field names for Recipe."},
]

response = client.beta.messages.create(
    model="claude-opus-5-6",
    max_tokens=16000,
    betas=["compact-2026-09-04"],
    messages=history,
    compaction={"type": "summarize"},
)
print(f"Stop reason: {response.stop_reason}")
```

**`history`** is typed as a list of `BetaMessageParam`, which lives in `anthropic.types.beta`. It holds the conversation in its current state.

**`compaction={"type": "summarize"}`** turns the call into a summary request. Every message in the request is summarized, once.

**`betas=["compact-2026-09-04"]`** supplies the beta header. This call needs it, and so does each later request that includes the signed `compaction` block that comes back.

**`max_tokens=16000`** is a ceiling for the entire call. Thinking draws on the same allowance as the summary text, so the number has to be generous enough for a long summary.

**`response.stop_reason`** is the value to inspect afterward, and the script prints `Stop reason: compaction`.

One detail surprises many readers. The last message asks for field names for Recipe, yet `claude-opus-5-6` proposes none in this response. A compaction request is not a conversation turn, and the summary merely notes that the user asked for those names.